Before a capability joins the standard Claude API, developers reach it through a beta header, the mechanism that opens experimental features and new model capabilities early. Per-user credential storage for Claude Managed Agents sessions is in that stage on all models, from `claude-haiku-4-5-20251001` to `claude-opus-5-6`. The feature is called vaults, and the beta header it requires is:

```
managed-agents-2026-04-01
```